An application that depends on how recent a model's knowledge is can compare two dates across the Claude lineup. October 2026 marks the point through which Claude Sonnet 5.6 and Claude Opus 5.6 know the most and are most dependable. June 2026 is that point, called the reliable knowledge cutoff, for Claude Fable 5.2 and for Claude Haiku 5.5, whose training data cutoff falls in the same month.